**Q: There seem to be several gcloud login commands and I keep mixing them up. Which one matches which way of calling Claude?**

For Claude Models on Google Cloud (Google managed), it depends on whether you use the Anthropic SDK or cURL.

The SDK client relies on Application Default Credentials. Setting those up might require:

```bash
gcloud auth application-default login
```

With cURL, you can use a token printed by gcloud. The token command draws on the gcloud CLI's own login, so sign in there beforehand:

```bash
gcloud auth login    # or: gcloud init
gcloud auth print-access-token
```

The order matters in the second block: run `gcloud auth login` or `gcloud init` first, then ask for the token. In both cases the credentials are for the identity whose IAM role includes `aiplatform.endpoints.predict`.